**Early finishers and the closing question**

Students who finish early need a task, and the lesson closes with a reflective question. Anthropic's k12-lesson-differentiation skill registers both in the `shared` block of `differentiation.json`. The task for early finishers addresses the student directly in the second person, gives directions, and leaves out any rationale; its key is `anchor_activity`. The reflective question that comes at the close is stored under `reflect_prompt`.